Benchling notebook URLs appear in Claude's study summaries when Claude is connected to Benchling, in a form like `benchling.com/entry/bfi_ZWJIMRJbt`. Clicking one lets the user review the original experiment protocols, attachments, results and visualizations. The links give full context beyond what Claude's summary itself shows, so a reader can check the underlying experiment directly in Benchling.